**Six hours of files are sitting in my agent's sandbox and the session is about to run out of budget. Should I be copying them out right now?**

Hitting the budget won't cost you those files. In Claude Managed Agents (beta), a session budget is a hard spend ceiling, and reaching it pauses the session rather than terminating it. The session's status becomes idle and its `stop_reason` is `budget_reached`. Its history and its sandbox are both preserved, the same as for any other idle session. To let the agent pick up again, change or remove the budget with a session update, which resumes the work that the budget paused. A new cap has to be strictly greater than the list cost (spend at public list rates) that the session has already consumed.